The Cerebrium Skills plugin, according to its Claude marketplace listing, is for deploying and operating real-time AI workloads. The listing places those workloads on serverless GPU and CPU, and it names four kinds of endpoint that they run through: REST, streaming, WebSocket and async. In the listing's own words, the purpose is to "deploy and operate real-time AI workloads on serverless GPU and CPU".